**Q: I've just joined a research team and we're trying the initiating-coverage skill from Anthropic's anthropics/financial-services repository. When the valuation step finishes, what should I expect to receive?**

A: Task 3 (Valuation Analysis) specifies a valuation analysis of 4-6 pages plus Excel tabs. It has five parts: a DCF (discounted cash flow) analysis with sensitivity tables, a comparable companies analysis, precedent transactions, a valuation football field, and a price target and recommendation. Precedent transactions are included only if applicable. Treat the deliverable as a draft. The repository's README says that its agents draft analyst work product for review by a qualified professional, that nothing in the repository is investment advice, and that you are responsible for verifying outputs.